**Sketching the setup phase for a Claude Managed Agents app on Amazon Bedrock. On the Claude API we register an environment, upload skills and upload input files before the first session. Which of those calls carry over?**

None of the three. Claude Managed Agents on Amazon Bedrock (in beta) has no environments API, no Skills API and no Files API.

- **Environment:** set the session's `environment_id` to an Amazon Resource Name (ARN), which selects the sandbox where the agent's tools run.
- **Skills:** a skill is a folder in the sandbox or, with Amazon Bedrock AgentCore Runtime, in Amazon S3. There are no prebuilt skills.
- **Files:** a new session names files and folders in the sandbox or, with AgentCore Runtime, in Amazon S3 buckets.

The three resources that the SDK does support on Bedrock are agents, sessions and memory stores.